**An error message mentions a "Bundle Domain": what kind of error is it?**

A Claude Tag API message such as "the Bundle Domain is read-only" refers to a domain entry, one of the items in a Bundle that allow or block hosts. Messages with this wording follow requests that change those entries. Expect status `400` on them, apart from `domain_already_exists`, whose status is `409`. In the Claude Tag API, a beta that is limited to Claude Enterprise organizations, this group is known as the domain errors.